**Q: Porting my Zoom app to the Mac. What's the Objective-C way to get at AI Companion, and what types come back?**

In the Zoom Meeting SDK for macOS, import `<ZoomSDK/ZoomSDK.h>`, call `[[ZoomSDK sharedSDK] getMeetingService]`, and then `[meetingService getAICompanionController]` to obtain a `ZoomSDKMeetingAICompanionController`. As the AI Companion reference in the partner-built Zoom plugin for Claude (Anthropic's knowledge-work-plugins repository) shows, `isAICompanionEnabled` returns a `BOOL`, and `getAvailableFeatures` returns an `NSArray` whose elements are `NSNumber` values, so the loop variable is an `NSNumber *`.

```objc
#import <ZoomSDK/ZoomSDK.h>

ZoomSDKMeetingService *meetingService = [[ZoomSDK sharedSDK] getMeetingService];
ZoomSDKMeetingAICompanionController *aiController = [meetingService getAICompanionController];

BOOL isEnabled = [aiController isAICompanionEnabled];

NSArray *features = [aiController getAvailableFeatures];
for (NSNumber *feature in features) {
    NSLog(@"Feature: %@", feature);
}
```